Five unreturned voicemails over six weeks form a pattern, and it is the kind of pattern a single student in a law school clinic might not raise unprompted. A communications log makes it visible to supervisors. That example and argument, under the heading of supervision visibility, come from `/client-comms-log`, the skill for logging client contacts in Anthropic's legal-clinic plugin in the anthropics/claude-for-legal GitHub repository.